**Hey, total beginner question: for something simple like opening hours, what does a good sample answer look like in a Claude support prompt?**

Anthropic's Python Acme Insurance example includes exactly that case. The hours are stored in the static context, the block of fixed company facts, as "Business hours: Monday-Friday, 9 AM - 5 PM EST". The second sample conversation answers from that fact and then invites the next question:

```text
<example 2>
H: Hi, what are your business hours?

A: Our business hours are Monday to Friday, 9 AM to 5 PM EST.
If you have any questions or need assistance, feel free to reach out during those times.
How else can I assist you today?
</example 2>
```

The reply states the hours in its first sentence, keeps them consistent with the company information, and ends by asking how else it can help.